A beekeeper tracks hive weight through the season and wants a graph whose horizontal scale runs by calendar date. A script builds it, but Excel offers to repair the workbook.

Anthropic's xlsx skill, in the anthropics/skills repository, has a note for charts made with the Python package openpyxl that use a `DateAxis`, the axis type for dates. Such a chart needs one more setting on its vertical axis:

```python
chart.y_axis.crossAx = 500
```

The skill states the consequence of leaving it out: Excel may offer to repair the file. This setting comes on top of the skill's general rules for every new chart with axes, which include `chart.x_axis.delete = False` and `chart.y_axis.delete = False` so that Excel draws the axes, and `chart.roundedCorners = False`.